Pixel positions keep drifting in a home-brewing supply bot. Its workaround for following a link is to grab an image of the page, have the model estimate where the link sits, and click there, all for a link whose label is perfectly clear.

The browser use tool on Claude Platform (`browser_toolset_20260801`) offers a shorter path through element references. A result from the `read_page` member tool tags each element, as in this line:

```text
link "Getting started" [ref_2]
```

Once the application returns that text, Claude holds references it can act on. Its next turn can click `ref_2` to open the getting-started page, with no need to locate the link in a screenshot first. The application still performs the click in its own browser. Screenshots and viewport coordinates remain part of the toolset as the other way to work with a page.